**A workflow that spans a web app and desktop software**

*Our agent pulls figures from a web dashboard, then types them into a native desktop program. Must I pick between browser use and computer use? Do they share coordinates?*

Declare both toolsets in the same Claude API request. The browser use tool is meant for tasks that stay inside webpages, which suits the dashboard step, while `computer_toolset_20260801` gives Claude screenshot, mouse and keyboard control of the desktop.

They don't share coordinates. The two toolsets work independently, each in its own coordinate frame, so keep their positions separate in your executor. Some members have the same name in both, such as `screenshot` and `key`. Tell those calls apart by `toolset_name`: desktop actions carry `"toolset_name": "computer"`. Dispatch on the pair of `toolset_name` and `name`.